Reseller billing changes how Claude Tag usage is funded. When an organization bills through a reseller, its usage is funded through that reseller. The Claude Tag usage page at `claude.ai/admin-settings/usage/claude-tag` is not available to such an organization, and the usual steps for setting a spend limit, which are opening that page and entering an amount, don't apply.